# Decision guide: CDN or npm for Zoom Cobrowse

The Zoom plugin, a partner-built Claude plugin in Anthropic's `knowledge-work-plugins` GitHub repository, includes a skill for the Zoom Cobrowse SDK. Its concept file `distribution-methods.md` covers an early decision in a Cobrowse project: how the SDK gets into your application.

**The two options**

According to the skill, Zoom Cobrowse supports two kinds of integration:

- **CDN-based**, where the code is delivered from a content delivery network.
- **npm-based**, where the code is installed as a package through npm, the JavaScript package manager.

The skill says that the choice between them depends on your architecture.

**Three questions to answer first**

The skill names three factors to base the choice on. They can be asked as questions about your own project:

1. *How much control over the UI do you need?* The degree of user-interface control is the first factor listed.
2. *Do you host your own agent experience?* Whether you host it yourself is the second factor.
3. *What are your deployment and CSP constraints?* CSP stands for Content Security Policy, the browser mechanism that limits where a page may load resources from. The skill lists it together with deployment constraints as the third factor.

**Where to read next**

After listing the factors, the Cobrowse SDK skill points to two further references, titled "Get Started" and "Features (official)". This matches the stated purpose of the Zoom plugin as a whole, which is to route users into the right Zoom references without making them read the whole doc tree first.